No decision is coming for a company that submits from its vendor's link and is told, in place of the usual status, that its organization isn't eligible yet. That message means Anthropic's Verification Portal never sent the application for Enterprise Frontier Safeguards, which is in beta, so watching the inbox is pointless. An application that did go out is marked differently: after submission, its page reads **In review**.